**What `deny_reason` accepts and who reads it**

`deny_reason` holds the text an end user sees when an Inference hooks verdict has `action` set to `deny`. The verdict comes from the AI security server, the HTTPS service that a Claude Enterprise organization runs to allow or deny governed requests. The value is a string or null, capped at 500 characters; Anthropic truncates anything longer. Two cases limit its effect: on an `allow` verdict it is ignored, and on a file frame (the request sent for a file check) it might not reach the user.

```json
{
  "action": "deny",
  "deny_reason": "Your organization's policy blocks this request."
}
```